**Bug ticket: "Orchestration example stops after one turn with two subtasks"**

*Environment:* Anthropic's single-file Python orchestration mode example for the Claude API, model `claude-opus-5-6`. Orchestration mode is the session switch that makes the model split substantive tasks among parallel subagents through a tool called Workflow.

*Reported:* A large review was requested with the mode on. No more than two subtasks were accepted, and the run ended after a single turn. The reporter expected ten agents at a time.

*Cause:* The reporter's shell had `DOC_TEST_MODE` set. These lines read it:

```python
MAX_CONCURRENT = 10
DOC_TEST_MODE = bool(os.environ.get("DOC_TEST_MODE"))
MAX_TOTAL_SUBTASKS = 2 if DOC_TEST_MODE else 200
MAX_SUBAGENT_TURNS = 1 if DOC_TEST_MODE else 15
MAX_MAIN_TURNS = 1 if DOC_TEST_MODE else 30
```

The variable serves Anthropic's automated docs harness, which only has to confirm that the file compiles and completes quickly. With it set, both loops shrink to one turn and the full orchestration never happens.

*Fix:* Unset `DOC_TEST_MODE` and run again.

*What to expect afterward:* One Workflow call may queue up to 200 subtasks, while at most 10 subagents run simultaneously. The two caps are separate so that the model can plan a large backlog without launching all of it at once. Each subagent has a `report_findings` tool, so its results come back as structured JSON instead of prose. Shell commands go through `bash_20250124`, a tool that Anthropic defines and the example runs locally.

*Follow-up question:* The reporter also tried the PHP port and never saw parallel agents there. That is expected, because the PHP port is sequential and ignores `MAX_CONCURRENT`.

*Status:* Closed, working as designed.